Watching Claude Code work on her Rails app, Hannah noticed many shell commands such as `cat`, `sed` and `grep` just to look at or change files. She had been adding a line to her prompts asking it to stop shelling out for simple file work.

Two releases targeted that pattern. Claude Code 2.1.21 (January 28, 2026) improved Claude to prefer its file operation tools, Read, Edit and Write, over cat, sed and awk. A week later, 2.1.31 (February 4, 2026) improved Claude Code's system prompts to guide the model more clearly toward the dedicated tools Read, Edit, Glob and Grep in place of `cat`, `sed`, `grep` and `find`, reducing unnecessary bash usage.

These changes steer tool choice; they were described as a reduction, not a ban on bash. Hannah can check with `claude --version` that she is on 2.1.31 or later.